**Audit reason `xff_unparseable`**

`xff_unparseable` is the audit reason the Claude apps gateway records when it refuses a request with `403` because a trusted proxy sent an `X-Forwarded-For` entry that isn't an IP address. The real client is then unknown, and the gateway logs one warning that names what to check. The refusal happens only where `access_control.allow_cidrs` or `access_control.deny_cidrs` applies to the request. Where neither list applies, the request is served, and the proxy's own address stands in as the client IP for per-IP rate limits and audit.